**Got figures beyond deep research? I care about exam-style questions and physics problems on Claude Opus 5.5.**

Anthropic measured a single agent on Humanity's Last Exam (HLE) and on an internal set of 70 research-level physics problems. "Changes" below means the "Time matters here" sentence plus a clock like `[elapsed 252s]`.

| | HLE | Physics set |
| --- | --- | --- |
| `low` score vs. `medium` | 3.4 points lower | 14.0 points lower |
| `low` typical-task time vs. `medium` | 30% less | 47% less |
| `medium` with changes, score vs. `low` | 2.5 points higher | 11.0 points higher |

That recovered score takes time. Across HLE, the physics set and the DRACO research benchmark, the typical task at `medium` with the changes ran 1.2 to 3.2 times as long as at `low`.